A hackathon team has a single web page that turns a typed list of board-game pieces into house rules. They have no server of their own and want the page's code, running in the visitor's browser, to talk to Claude through Anthropic's SDK.

Browser use of the SDK has been supported since August 22, 2024. On that date, Anthropic added support for it by returning CORS headers in Claude API responses. CORS (cross-origin resource sharing) headers are what let a browser accept a response from another site. The feature has to be enabled in the SDK. The team does that by setting this option in the SDK instantiation, the place in their code where the SDK is set up:

```
dangerouslyAllowBrowser: true
```

The option name is spelled exactly that way, and its value is `true`.